A platform engineer is scripting a rewrite of the GitHub access Claude has in his company's Slack. He knows the read call hides some grants and fears that posting back only what he can see will erase the hidden ones.

With one exception, it will not. In the beta Claude Tag API, a read of a Bundle's repositories omits access to a personal account's repositories and access that Claude's GitHub App cannot use now. Update Bundle Repositories leaves such unreturned access untouched:

```
POST /v1/organizations/claude_tag/bundles/{bundle_id}/repositories
```

The exception concerns an `owner/*` entry. When an update adds `owner/*`, it removes access to any repository in that GitHub organization that Claude's GitHub App no longer reaches. If his script introduces such an entry, that removal is the one change to hidden access he should expect.